**`active_seconds` in `BetaManagedAgentsSessionUsage`**

`active_seconds` is an optional field of `BetaManagedAgentsSessionUsage`, the session usage object in the Claude Managed Agents beta Sessions API. It gives the cumulative time in seconds during which the session had at least one thread in running status, and it is the duration the session's runtime cost is priced on. Overlapping activity from concurrent threads is counted once. This differs from `stats.active_seconds`, which sums each thread's own active time.

```
active_seconds: optional number   (format: double)
```